Backbone generation is followed by sequence design in a binder design campaign, and sequence design is cheap enough that the pair need not be launched separately. Any two light steps that always come in that kind of fixed order can be chained into a single run:

```
step-one && step-two
```

The line is a generic pattern rather than a real tool command. It belongs to the batching rule in the step catalogue (`steps.md`) of binder-gauntlet, in the anthropics/life-sciences repository.